**Header says one thing, JSON body says another. What does my MCP server return?**

It returns HTTP `400 Bad Request` with JSON-RPC error code `-32020`, named `HeaderMismatch`. Under MCP Streamable HTTP (protocol version 2026-07-28), any server that processes the message body MUST check that header values, such as `Mcp-Name` and the `Mcp-Param-{Name}` copies of tool parameters, match the corresponding body values. Values wrapped as `=?base64?...?=` are decoded before the comparison. If any check fails, the server MUST reject the request:

```json
{
  "jsonrpc": "2.0",
  "id": 1,
  "error": {
    "code": -32020,
    "message": "Header mismatch: Mcp-Name header value 'foo' does not match body value 'bar'"
  }
}
```

Integer parameters SHOULD be compared numerically, so `42.0` equals `42`.